# Review of a runbook for Claude Desktop SSH hosts

A teammate drafted these notes for errors that appear when Claude Desktop sets up an SSH remote session on a host:

```text
[SESSION_LIMIT]        set MaxSessions 10 in sshd_config, done
[EXEC_NO_INPUT]        escalate to host admin
[CLI_NOT_RUNNABLE]     always old glibc, run ldd --version on the laptop
[SERVER_NOT_RUNNABLE]  restricted login shell
[SETUP_DIR_NOEXEC]     security software
```

**Line 1.** The value is reasonable, since 10 is OpenSSH's default, but the SSH server must be reloaded after `MaxSessions` is raised. Please add the fallback too: when a host has to keep its limit, use the OpenSSH client on the device that runs Claude Desktop. The visible text is `<host> allows too few SSH sessions per connection`.

**Line 2.** Escalation comes second. For `Commands on <host> get no input`, the user first makes sure that startup files on the host, like `~/.bashrc` or `~/.zshenv`, ask no questions in non-interactive shells. If none of them asks, the administrator lets SSH commands receive input.

**Line 3.** Two corrections. A glibc older than 2.17 is one cause of `Claude Code didn't run on <host>`, not the only one, and `ldd --version` belongs on the host. Add an entry for `Unsupported remote platform`, which calls for a host with a supported operating system and processor.

**Lines 4 and 5.** These causes are swapped. Security software on the host goes with `[SERVER_NOT_RUNNABLE]`, and a restricted login shell goes with `[SETUP_DIR_NOEXEC]`. The draft also omits a home directory mounted `noexec`. Both codes show `Ask <host>'s administrator to let Claude's server run`, and the goal is the same: the SSH user can run programs from `~/.claude/remote`.